Attribution results, which assign conversion credit to marketing touchpoints, should be read as directional rather than absolute, because every model has flaws. Having some model still beats having none, and multi-touch beats single-touch. Where nothing exists yet, last touch is the recommended starting point for being the simplest and most actionable, and setting it beside first touch reveals the awareness channels versus the conversion channels. This advice comes from the `/performance-report` skill in Anthropic's marketing plugin.